**An `@Claude` mention restarts channel reading**

An `@Claude` mention from a person reaches Claude Tag even after it has stopped reading a Slack channel because of high message volume or inactivity. Once Claude posts its reply, it reads the channel's messages again. A mention inside a message from another app or bot has the same effect, except in the cases that block a bot's reply: the channel's **Respond automatically** setting is off, or the channel is a Slack Connect channel shared with another company.